If Mutect2, the GATK somatic variant caller, finishes an nf-core/sarek run with no variants, the troubleshooting advice in Anthropic's Bio-Research plugin is to verify how tumor and normal samples are paired in the samplesheet. The pairing is marked by a number on each row: tumor rows carry 1 and normal rows carry 0. For example, `patient1,tumor,L001,tumor_R1.fq.gz,tumor_R2.fq.gz,1` is a tumor row. That last field is the `status` column in the header `patient,sample,lane,fastq_1,fastq_2,status`.